**Claude Code subagents and the parent's prompt cache**

A subagent in Claude Code starts a conversation of its own, with a system prompt and tool set separate from the parent's. Because the two request prefixes differ, the subagent's first request does not read the parent's prompt cache. It warms its own cache across its turns instead. The parent's cache is unaffected: the subagent's call and its result are appended to the parent conversation, so the parent's prefix remains intact.